**Briefing for engineering leads: adopting the redesigned Claude Code desktop app**

**What shipped.** Anthropic released a redesigned Claude Code desktop app on April 14, 2026, aimed at running more Claude Code tasks at the same time. The main additions were a sidebar for handling multiple sessions, a workspace layout arranged by drag-and-drop, a terminal and a file editor built into the app, and a set of performance and quality-of-life improvements.

**Who gets it.** At release, the app was available to all Claude Code users on the Pro, Max, Team and Enterprise plans, and via the Claude API. New users download the app. Anyone who already has it installed updates and restarts.

**Plugins.** The desktop app reached parity with plugins for the command-line interface (CLI). If the organization manages Claude Code plugins centrally, those plugins work in the desktop app exactly as they do in the terminal. The same holds for plugins that an individual developer has installed locally.

**Where sessions run.** Sessions can still run locally or in the cloud. For remote machines, the redesign extended SSH support to Mac alongside Linux, so developers on either platform can point sessions at a remote machine.

**Reliability and speed.** According to Anthropic, the app was rebuilt under the hood for reliability and speed. One visible result is streaming: the app now shows responses as Claude generates them.